**Q: If I restart Claude inside a long thread, do I have to explain everything again from scratch? I'd hate to lose an hour of discussion.**

What's written in the thread carries over. In Claude Tag, each thread has its own session, and sending `@Claude !restart` inside a thread replaces that thread's session. The new session rereads the thread, so it keeps whatever is in the messages.

Everything else the old session was carrying gets dropped. That is the purpose of the command when a session has picked up context you don't want the next reply to build on. Claude archives the old session and confirms once the fresh one is ready.